**Mixed refresh errors across a customer list**

Imagine a refresh run over all customers of a Linked billing app (beta, Claude Platform OAuth) after someone changed the operator service account that bills them. Tokens that had been revoked or had expired beforehand come back with `invalid_grant`. Had the account been archived instead, those dead tokens could return either error, so the code alone wouldn't show their state. In both situations, `auth.claude.com` refuses each refresh of a token that was still working, and the error it uses is `unauthorized_client`.